Company settings and configuration in a procurement account can be reached from Claude through tools named after each item. Departments and locations correspond to `get_department` and `get_location`. Accounts, categories and currency correspond to `get_gl_account` (general ledger accounts), `get_item_account`, `get_category`, `get_expense_category` and `get_currency`. Fields and lookups are covered by `get_field`, `get_options_for_field`, `get_lookup` and `get_lookup_option`, while `get_permission_group` and `get_context_library` round out the group. The Claude Marketplace lists these thirteen tools under the plugin for Zip, a procurement platform.